Hana's observability backend issues tokens that rotate. She pasted one into her telemetry setup for Claude Code, and she has to replace it by hand each time it changes.

The Claude Code setting `otelHeadersHelper` is meant for backends like hers. It runs a command she supplies to generate the headers that Claude Code sends with OpenTelemetry exports over `http/protobuf` or `http/json`. Claude Code runs the command at startup and then periodically, so a script that fetches the current token keeps the headers up to date.

```json
{
  "otelHeadersHelper": "/bin/generate_otel_headers.sh"
}
```

The script must print a JSON object of string header values to stdout. Hana's might produce something like this:

```json
{"Authorization": "Bearer CURRENT_TOKEN"}
```

She should confirm that her exports use one of those two HTTP protocols, since those are the ones the setting covers.